A roofing inspection app sends Claude a full set of site photos plus a scanned report in one request through Amazon Bedrock. The developer estimated the tokens and found plenty of room in the context window, yet the largest jobs are too big to send.

Tokens are only one of two ceilings. Bedrock limits each request payload to 20 MB. A request with large documents or many images might hit that size limit before it reaches the token limit. A wide window does not change this: on the `bedrock-runtime` endpoint, Claude 4.6 and later models have a 1M-token context window, and the payload cap is still 20 MB.

The app should therefore measure the size of each request as well as its token count, and keep every payload within 20 MB. A job whose photos add up to more than that cannot go in a single request.